The five steps of the no-gap Docker Compose change for a Claude Enterprise MCP tunnel move one host from its current Compose project to a second one while it keeps serving. They run in this order:

1. Make the change.
2. Start the new proxy (`mcp-proxy`).
3. Start the new tunnel client (`tunnel-client`).
4. Test the new project with tool calls.
5. Stop the first project.

Run every step in a single shell, with the install's deployment directory as the working directory. Step 2 sets the shell variables `OLD` and `NEW` to the two project names, and the commands in later steps read them.